A tech lead named Tomasz is preparing a design review. Two engineers on his team learned different ways of putting interactive screens inside AI chat tools, one from MCP-UI and one from the OpenAI Apps SDK, and they keep arguing about which lineage to follow.

Tomasz can point both to MCP Apps, the official extension for interactive user interfaces over the Model Context Protocol (MCP). Its foundational proposal is SEP-1865, where a SEP is a numbered proposal made through MCP's SEP process. SEP-1865 was proposed on 2025-11-21, and it unified the MCP-UI and OpenAI Apps SDK approaches. For the review, he cites SEP-1865 as the origin of the shared design and links the resulting specification in the GitHub repository modelcontextprotocol/ext-apps.